# Recipe: A Small Script That Takes a Session ID and Fetches Its Results

Suppose that the only thing you have is a Claude Managed Agents session ID, a string with the `sesn_` prefix. This TypeScript script uses the beta SDK calls to print the session's state and save its output files.

```typescript
import Anthropic from "@anthropic-ai/sdk";
import fs from "fs";

const client = new Anthropic();

const session = await client.beta.sessions.retrieve("sesn_011CZxAbc123Def456");
console.log(session.status, session.usage);

const outDir = `session_files/${session.id}`;
fs.mkdirSync(outDir, { recursive: true });

const files = await client.beta.files.list({
  scope_id: session.id,
  betas: ["managed-agents-2026-04-01"],
});
for (const f of files.data) {
  if (!f.downloadable) continue;
  const resp = await client.beta.files.download(f.id);
  const buffer = Buffer.from(await resp.arrayBuffer());
  const outPath = `${outDir}/${f.id}`;
  fs.writeFileSync(outPath, buffer);
  console.log(`Saved ${f.filename} to ${outPath}`);
}
```

**Notes on the ingredients**

- `retrieve` returns an object whose `status` and `usage` fields the script logs first.
- Every session gets its own folder, created with `{ recursive: true }`, and every file in it is named by ID. The script prints `f.filename` in a log line but never writes to a path taken from it, because that value is untrusted.
- The `downloadable` test matters because the listing includes mounted input files as well as outputs.

**Variations**

If this code runs right after a `session.status_idle` event, allow for the indexing lag of about 1-3 seconds and repeat the list call once or twice when it returns nothing. The same session ID also works with `client.beta.sessions.archive` and `client.beta.sessions.delete`. When no ID is at hand, `client.beta.sessions.list()` can be called with no arguments.